**`stop_reason: "tool_use"` plus a code execution caller**

`stop_reason: "tool_use"` signals a paused script in programmatic tool calling when it appears alongside a `tool_use` block whose `caller` names a code execution version. Programmatic tool calling is the Claude API feature in which Claude's code calls your tools, available with code execution version `code_execution_20260120` or later. The combination below means the code is waiting for your client to supply a result. Read both the stop reason and every block's `caller` to tell a pause from a completed execution.

```json
{
  "content": [
    {
      "type": "tool_use",
      "id": "toolu_def456",
      "name": "query_database",
      "input": { "sql": "<sql>" },
      "caller": { "type": "code_execution_20260120", "tool_id": "srvtoolu_abc123" }
    }
  ],
  "stop_reason": "tool_use"
}
```